**Q: So every item under Relationship Signals in a `/pre-meeting` prep doc should trace back to something I can check?**

That's the rule. The `/pre-meeting` skill in Anthropic's Claude for Financial Advisors plugin requires a citation for every relationship signal. A signal from the meeting-intelligence tool (for example Zocks) is cited by date, plus the meeting ID if the tool returned one. A signal from the CRM is cited by field name, for example "per CRM notes field." The skill also says what happens when nothing supports a signal: "A signal with no source behind it doesn't go in the doc."